**Domain-restricted sharing, on by default since May 3, 2024**

Domain-restricted sharing confines IAM grants to members of your own Google Cloud organization, and organizations created on or after May 3, 2024 have it on by default. It matters for customer-owned storage in Enterprise Frontier Safeguards (EFS, in beta), where a setup file grants Anthropic access to your bucket. With the setting on, those grants can't be made until you allow the required accounts. Skip that and the apply halts, reporting an error such as "One or more users named in the policy do not belong to a permitted customer."